**Reviewing only selected pull requests in a busy repository**

In a high-traffic GitHub repository, a team may want to pick the pull requests that Claude looks at. One setting holds reviews back until a person asks for one with this comment on the pull request:

```
@claude review
```

That setting is the "Manual" trigger of Code Review for Claude Code. It is chosen per repository, on Team and Enterprise plans where zero data retention is turned off.